A consulting firm generates branded reports with Claude, loading its packaged house-style know-how into each request. While tidying the code, an engineer finds a dated beta header on these calls. She can't tell whether deleting it will break report generation, or whether leaving it will eventually cause odd behavior today.

The feature is Agent Skills, managed through the Skills API at `/v1/skills`. Both left beta on the Claude API on August 19, 2026. The `skills-2025-10-02` beta header is no longer required, and that includes Messages API requests that load Skills through the `container` parameter, which is how her report calls work.

Requests that still send the header continue to work unchanged, so older services can keep it while she migrates. New code can call `/v1/skills` or pass Skills in `container` with no Skills beta header at all.